While debugging an odd migration result, Sanjay suspects that the helper agent changed models partway through the job. His logs hold only the starting model, so he can't confirm it.

`modelsUsed` on `AgentOutput`, the result type of the TypeScript Agent SDK's `Agent` tool, answers this. It lists the models the subagent used, in order, and is present only when a mid-run swap happened. A model appears again when the run swapped back to it: a run that went from model A to B and back lists A, B, A. On `"async_launched"` results (background tasks), the list covers the models used before backgrounding.

```typescript
import type { AgentOutput } from "@anthropic-ai/claude-agent-sdk/sdk-tools";

function logSwaps(out: AgentOutput) {
  if (out.status === "completed" && out.modelsUsed) {
    console.log(out.modelsUsed.join(" -> "));
  }
}
```

The field requires Claude Code v2.1.212 or later. The SDK version tracks the bundled Claude Code version, so Sanjay needs an SDK release with patch number 212 or later.